**`terraform apply` and the agent's model**

`terraform apply` brings a Claude Managed Agents (beta) agent back in line with its resource when the agent is managed with the Terraform provider. That includes the model. If you move the agent to a new model somewhere else, such as with an SDK update call, while the resource still names the old one, the next apply changes the model back. Put the new `model` object, meaning the model's ID plus each setting you chose, in the agent's resource so that the migration lasts.